A long system prompt sent to the Claude API from PHP can be placed in the prompt cache. The Anthropic PHP SDK accepts the system prompt as a list of text blocks, idiomatically written as plain arrays whose keys are camelCase. The final block in that list receives the cache marker, whose value is `['type' => 'ephemeral']` and whose key is `cacheControl`:

```php
system: [['type' => 'text', 'text' => $longSystemPrompt, 'cacheControl' => ['type' => 'ephemeral']]],
```